# Questions about a `host:port` proxy value in Claude Code

An administrator found this line in a scheduled job's environment and asked whether it needs to change:

```bash
export HTTPS_PROXY=proxy.example.com:8080
```

**Why does the cron job start with that value?** From Claude Code v2.1.327 onward, some starts proceed even though `HTTPS_PROXY` lacks `http://`. The condition is that neither standard input nor standard output is a terminal, which holds when cron, an SDK, or Claude Desktop starts Claude Code.

**Should it be left alone, since it works there?** No. Write a complete URL, even where a bare `host:port` gets by in some sessions:

```bash
export HTTPS_PROXY=http://proxy.example.com:8080
```

**What happens when Claude Code can't parse a proxy URL?** If the URL comes from the shell or `~/.claude/settings.json`, launch halts, and the error message identifies the variable that needs fixing.

**Does a successful launch prove the address is right?** It doesn't. A wrong proxy address, like a bad certificate path, typically goes unnoticed until a later request fails with a connection or certificate error.

**How can I see which proxy a session is using?** Type `/status` in an interactive session. The **Proxy** row gives the active URL, and an unparseable value is labeled invalid and ignored. The same screen helps with mutual TLS (mTLS): **mTLS client cert** and **mTLS client key** show up only after their files load, so an absent row signals a failed load whose reason is in the debug log.

**Is a shell export enough for background agents?** No. Set the proxy in the `env` block of `~/.claude/settings.json` or in managed settings, since only settings reach every background session on every machine.